To keep a coding agent's context on its primary task, exploration can be handed to helpers that each have a separate context window and send back only distilled findings. Searches of a large codebase and independent questions then run in the background, in parallel, while the main agent goes on writing code, editing files and running commands on its own. Anthropic describes this arrangement as an instance of the orchestrator-subagent pattern, and the product that works this way is Claude Code.